**Claude drafted an onboarding plan for me as a doc. Do I have to export it for the hiring manager to edit, and can coworkers already see it?**

There's no need to export it, and other people can't open it yet. Claude Docs lets you share and edit a document with your team directly in Claude, and the doc stays closed to others until you share it.

To bring in the hiring manager, click **Share**, add them, and give them edit access. They can then edit the plan themselves or leave a comment. Add anyone else who needs to work on the plan in the same way.